**Code review: a long-running Python agent on Claude Opus 5.6**

The submitted code calls the Claude API through the Anthropic Python SDK and enables compaction, the beta feature that summarizes earlier context server-side. Here `client` is an `anthropic.Anthropic()` instance and `messages` is the conversation history.

```python
response = client.beta.messages.create(
    betas=["compact-2026-01-12"],
    model="claude-opus-5-6",
    max_tokens=16000,
    messages=messages,
    context_management={"edits": [{"type": "compact_20260112"}]},
)
text = next(block.text for block in response.content if block.type == "text")
messages.append({"role": "assistant", "content": text})
```

**Approved: the request.** It goes through the beta namespace, names the `compact-2026-01-12` beta, and lists the `compact_20260112` edit under `context_management`.

**Blocking: the history keeps only text.** When compaction runs, the response includes a `compaction` block that later requests must carry. Saving `text` drops it. Replace the last line with:

```python
messages.append({"role": "assistant", "content": response.content})
```

**Blocking: `response.stop_reason` is never read.** That field says why the model stopped, and an agent loop depends on it. If tools are added to this request, a value of `tool_use` signals that Claude wants one called, and the loop should execute it and carry on. A value of `pause_turn` signals a pause that can be resumed, something agentic flows encounter.

**Add before using schemas.** Handle `schema_enforcement_failed` explicitly. It reports that the output never conformed to the schema you supplied. Throw that output away and do not run any tool from it.